# Briefing: Reviewing Helper Usage in a Zoom Video SDK React Native App

**Subject.** The Zoom plugin, a partner-built Claude plugin in Anthropic's knowledge-work-plugins repository, contains an architecture guide for the Zoom Video SDK's React Native wrapper. This briefing restates that guide as points a reviewer can check.

**What a helper is.** The wrapper exposes helper modules, objects whose APIs an app calls. According to the guide, they include modules for audio, video and share; for session, subsession and user; for chat, annotation, recording and transcription; and for phone and CRC.

**The expected flow.** The guide gives one usage pattern with four stages. Code first resolves the helper from context, next calls the helper API, then handles the event callback, and finally updates the UI or store. A chat feature, for instance, would resolve the chat helper, call its API, handle the callback and then update the interface or store.

**Questions drawn from the guide's advice:**

- Is event handling logic kept in a central place? The guide advises centralizing it.
- Does the code treat the codes that helpers return as versioned contracts? That is the guide's recommended stance on helper return codes.
- Are advanced helpers guarded by capability checks? The guide recommends this "where possible," a qualifier it attaches only to this point.

**Open point.** The architecture guide does not say which of the listed helpers count as advanced.